**Approving MCP servers, marketplaces and hook URLs in the Claude Code HIPAA settings example**

Reviewed MCP servers, plugin marketplaces and HTTP hook URLs each have a list in the Claude Code HIPAA settings example, and none of the three contains anything as shipped. For servers and marketplaces, an empty list blocks everything until the organization adds entries. The hook URL list belongs to the lists that merge across settings scopes. In order, the keys are `allowedMcpServers`, `strictKnownMarketplaces` and `allowedHttpHookUrls`.